The Resend connector, an MCP server in the Claude marketplace, covers six operations on outgoing emails: send, list, get, cancel, update and batch send. Messages can be HTML or plain text. Attachments can come from a local file, a URL or base64 data. The connector also supports CC/BCC recipients, reply-to, scheduling, tags and topic-based sending. One of its listed tools for this area is `cancel-email`.